**What format is the finished protocol from the clinical-trial-protocol skill, and can I keep it under version control?**

It is a markdown file. The Step 5 notes of the clinical-trial-protocol skill in anthropics/healthcare describe the concatenated `protocol_complete.md` as the final deliverable in markdown format, and they call the protocol "production-ready markdown suitable for version control." That phrase is the skill's own description. The same step's completion summary still labels the document a draft protocol for planning and discussion purposes only, and it lists reviews required before study initiation, including biostatistician review, IRB review and approval, and an FDA Pre-Submission meeting or IND/IDE feedback.